**What stayed, what was extended and what was rebuilt in the Claude Code desktop redesign**

Anthropic's redesign of the Claude Code desktop app, released on April 14, 2026, kept some capabilities as they were, widened others and rebuilt a few. The table sorts five areas by the kind of change.

| Area | Kind of change | After the redesign |
|---|---|---|
| Where sessions run | Kept | Sessions still run locally or in the cloud |
| SSH support | Extended | Covers Mac alongside Linux |
| Preview pane | Expanded | Opens HTML files or PDFs in-app, in addition to running local app servers |
| Diff viewer | Rebuilt | Faster, and built for performance on large changesets |
| App internals | Rebuilt | Reworked for reliability and speed, according to Anthropic |

The two extensions each add a case to an existing ability. With SSH support reaching Mac, a developer on either Mac or Linux can point a session at a remote machine. With the larger preview pane, an HTML file or a PDF can be viewed inside the app, in the same pane that runs local app servers.

Both rebuilds concern performance. The diff viewer, where a developer reads Claude's code changes before shipping them, was rebuilt with large changesets in mind. The app as a whole was rebuilt under the hood, and it now streams each response as Claude generates it.